A portfolio manager has finished a long research session in Claude and wants the findings saved somewhere his team can revisit. His IT administrator, meanwhile, wants to know whether she can restrict what gets saved or changed.

The DrugBank connector for Claude covers both needs. Its queries are read-only, but it can also write to the user's own DrugBank projects when the user asks it to. A project consists of pages of data and note blocks, and the connector can create and edit them. It can also build landscapes, either with `build_landscape` or with the landscape builder agent through `run_agent`.

The manager asks Claude to create a project and add his findings as data and note blocks. For the administrator, the answer is yes: an organization's administrators can limit which actions are allowed.